Mei, a QA engineer, has been feeding test logs and attachments into Claude Code all morning. Suddenly she gets `Request too large (max 32MB)`, even though `/context` suggests she has token room left. She assumes one of the two readings must be wrong.

Both can be right, because they measure different things. The context window limits how many tokens the model can take. The 32MB figure is the API's limit on the raw request body, checked before tokenization, and it is separate from the context window. The usual causes are large pasted content, tool results, or attachments. To recover, she reads the rest of the message. If it says `compacting cannot make it fit`, she presses Esc twice or runs `/clear`. Otherwise `/compact` drops accumulated images and attachments.